**What the Claude LTI Settings Button in Canvas leads to**

Opening Admin -> Settings -> Apps in Canvas, clicking "View App Configurations" and then using the Claude LTI Settings Button leads to an identifier that Claude for Education asks for. An administrator needs it to enable the Canvas connector under Organization settings > Connectors. That identifier is the Deployment ID, a different value from the Client ID found under Admin -> Developer Keys.